Twenty tools across three groups make up the toolset that Claude uses to answer questions from a FreshBooks account. The smallest group, `business-profile`, contains only `business-profile__list_businesses`, while the other 19 tools fall under `accounting-reports` and `accounting`. This toolset is the one shown on the Claude marketplace listing for the FreshBooks connector.